The worker for a Claude Managed Agents self-hosted sandbox (beta) is not tied to a particular vendor: you can build it on any sandboxing platform. Its job is the same everywhere, namely to claim sessions from a `self_hosted` environment's queue and run the agent's tool calls on infrastructure you control. Kubernetes has a specific recommendation from Anthropic, which is to use its Helm chart for running sandboxes.